Before a hosted website's database is restored or a 301 redirect is set, the user gets a preview, and nothing applies without the user's approval followed by `confirm=true`. The same rule covers creating a site, deploying and editing files, managing DNS verification and mail records, and backing up the database. These operations concern AI Server, the hosting run by Opus Growth, and the Claude marketplace listing attributes them to the Opus Growth connector.